A pension fund trustee looks at a smooth margin chart in an AI-made report and asks whether the points are real or were filled in to look plausible. For reports produced with the earnings-preview-single skill in the S&P Global plugin, the rule is short: "Every chart populated with actual MCP data. Never fabricate." MCP is the open standard the plugin's skills are built on, and this skill permits only two MCP data sources, Kensho Grounding (`search`) and S&P Global (`kfinance`). The rule covers all charts, including revenue and EPS, margin trends, stock price and P/E against competitors. It is an instruction to Claude and not a guarantee. The plugin's README warns that generated outputs and data may be incorrect and should always be verified.